**Tools, Prompts, Resources and Logs tabs in the MCP Inspector web client**

Four tabs of the MCP Inspector web client each appear when the connected server reports the matching capability:

- **Tools** (`tools`): browse schemas, fill arguments, call a tool and inspect results.
- **Prompts** (`prompts`): list prompts, supply arguments and preview generated messages.
- **Resources** (`resources`): browse, read and subscribe to resources.
- **Logs** (`logging`): view the server's `notifications/message` output, along with the level control appropriate to the connection's protocol era (legacy or modern).